**Create** and **Update** are the buttons you click to approve Claude's work on a design or slide deck in Claude Desktop for Claude for Government. When Claude asks to create a design or deck, or to save a change to one, click **Create** or **Update**. They are part of Design and Slides, which is in beta, needs Claude Desktop 6.6395.0 or later, and must be turned on by administrators.